A freelance developer opens his client's tool inside Zoom and sees an empty white area where the interface should be. He wonders whether the Zoom plugin for Claude, in Anthropic's knowledge-work-plugins repository, has a skill tied to that symptom.

The plugin's zoom-apps-sdk skill, its reference for web apps that run inside the Zoom client, lists "blank panel" among the triggers in its front matter. Other trigger phrases include "zoom app", "in-meeting app", "layers api", "immersive mode", "camera mode", "collaborate mode", "in-client oauth", "zoom mail", "domain allowlist", "runningContext" and "zoomSdk". For his case, the skill explains that Zoom shows a blank panel with no error message when the app's domain is missing from the Marketplace allowlist. If his next problem concerns sign-in, the skill points to the separate zoom-oauth skill for authentication flows.